After an administrator rolled out new environment settings for Claude Code, a developer's automation stopped finding values that it used to read. The script itself hasn't changed, and it still works when he launches it from his own shell.

The automation is a hook, a user-defined command that Claude Code runs at lifecycle events. A hook process inherits the parent environment, minus variables that Claude Code removes. The rollout included this setting:

```bash
export CLAUDE_CODE_SUBPROCESS_ENV_SCRUB=1
```

With `CLAUDE_CODE_SUBPROCESS_ENV_SCRUB` set to `1`, Claude Code takes the variables covered by the environment scrub out of the environment of most hooks, though not all of them. The developer should check whether his missing values are among those and stop depending on inheriting them.

A separate rule applies to a session that gets the HIPAA configuration: there, Claude Code also removes Anthropic credentials from the hook's environment.